The Code w/ Claude 2026 Tokyo agenda combined talks on a Founder stage, talks on a Builder stage, and a workshop. Alongside the scheduled sessions, demos and office hours ran all day. The two worked differently: attendees were invited to drop by for a demo between sessions, while office hours called for signing up in advance.